When a user says that nothing may be overlooked, or the job is a review, an audit or research, a miss is costly and a single pass over each item may not be enough. A dynamic workflow run in Claude Managed Agents (beta) can then be prompted so that a different agent examines every item again, including those that raised no flag, and sends failures back to be redone and re-reviewed. Expect roughly one additional agent for each item. If the user's priority is low cost or speed, leave this second-look review out of the system prompt.